# Look-alike pairs in the Claude Messages API: same rating or different?

Features with similar names do not always share a data retention rating. Each pair below is compared for zero data retention (ZDR, both Legacy ZDR and the beta EFS ZDR) and for HIPAA readiness.

## `web_search` and `web_fetch`: different

Web search delivers real-time results in the API response and is eligible for ZDR and HIPAA readiness. Web fetch is eligible for ZDR alone.

## Earlier and later web tool versions: different by default

Dynamic filtering arrives with `web_search_20260209` and `web_fetch_20260209` and continues in later versions. Because it relies on code execution, it is eligible for neither arrangement. By default, these search versions lose ZDR and HIPAA eligibility, and these fetch versions lose ZDR eligibility. Setting `"allowed_callers": ["direct"]` on the tool switches dynamic filtering off. That setting does not make web fetch HIPAA eligible.

## `computer` and `browser`: different

Both tools are client-side and ZDR eligible. Computer use, whose screenshots and files are captured and stored in your environment instead of by Anthropic, is also HIPAA eligible. Browser use is not covered under HIPAA readiness, and the API lets requests that include it go through unblocked.

## `/v1/skills` and `/v1/messages` with `skills`: the same

Moving Agent Skills from one endpoint to the other changes nothing. Both routes fall outside ZDR and HIPAA readiness, and skill data is retained according to Anthropic's standard policy.

An organization with HIPAA readiness enabled should not send protected health information (PHI) through any feature that is not HIPAA eligible. Under either form of ZDR, data handled by an ineligible feature falls outside the arrangement. For EFS ZDR, these ratings cover `api.anthropic.com` only.